**Q: We're about to bump `Anthropic.Foundry` from 0.8.0 to 1.0.0 in our .NET service. Is that a safe drop-in, or was anything flagged as breaking?**

Plan for a breaking upgrade. Version 1.0.0 of `Anthropic.Foundry`, the Foundry package of the Anthropic C# SDK, was released on 2026-10-21 and added support for the new API version 2026-10-21. That addition was listed both as a feature and as a breaking change. It was the only change reported for 1.0.0, so the move to API version 2026-10-21 is the thing to test your service against before you ship. Version 0.8.0, from 2026-10-14, was the release immediately before it.